# How to Map Data to a Financial Summary Slide

These steps follow `slide-templates.md`, the content mapping reference in the pitch-deck skill of the Pitch Agent plugin in Anthropic's `anthropics/financial-services` repository. The reference describes a typical financial summary slide, and the actual structure of the template in use takes priority.

**1. Collect the typical components.** The slide usually has key metric callouts for headline figures, a table of historical financials (actuals), a table of projected financials (estimates), and growth rates and margins. Trend charts are optional. The key metrics are Revenue, Growth %, Margins and EBITDA (earnings before interest, taxes, depreciation and amortization).

**2. Label the periods.** Historical periods take the letter A, for actual, and projected periods take E, for estimate. The two must be clearly distinguished. The example column headers in the reference are:

```
Metric | FY[Year-2] | FY[Year-1] | FY[Year]A | FY[Year+1]E | FY[Year+2]E
```

**3. Match each metric's definition to the source documents.** The reference names two pairs to watch: Revenue versus Net Revenue, and EBITDA versus Adjusted EBITDA. If the underlying document reports Adjusted EBITDA, a row titled simply EBITDA would not match it.

**4. Calculate growth rates consistently.** Each calculated rate should agree with the figure in the source documents or with a manual calculation.

**5. Ask the verification questions.** Confirm that historical and projected periods are clearly labeled, that calculated growth rates check out, and that metric definitions are consistent with the source documents.